**Can I omit the `memory_store` input and have the dream build memory from scratch?**

Keep the input and give it a blank store. A dream in Claude Managed Agents, a research preview feature on the Claude API, takes a pre-existing memory store plus past sessions. When transcripts are all you have, create an empty memory store first and pass it as the `memory_store` input. In Python, with the new store's ID in `empty_store_id`:

```python
dream = client.beta.dreams.create(
    inputs=[
        {"type": "memory_store", "memory_store_id": empty_store_id},
        {"type": "sessions", "session_ids": [session_a, session_b]},
    ],
    model="claude-opus-5-6",
)
```

Claude mines the transcripts for patterns and insights, and the result goes into a separate output memory store.